# One List Requirement, Two Languages: Speakers for a Conference Session

Suppose a program asks Claude (for example `claude-opus-5-6`) for the speakers of a session, each as an object, through structured outputs, the stable Claude API feature for schema-conforming JSON. The Claude Ruby SDK and the Claude PHP SDK express the element type, the list size and the field description in different places.

**Ruby**

```ruby
class Speaker < Anthropic::BaseModel
  required :name, String
  optional :topic, String, doc: "subject of the talk"
end

class Session < Anthropic::BaseModel
  required :speakers, Anthropic::ArrayOf[Speaker], min_items: 1, max_items: 3
end
```

**PHP** (imports omitted)

```php
class Speaker implements StructuredOutputModel
{
    use StructuredOutputModelTrait;

    public string $name;

    #[Constrained(description: 'subject of the talk')]
    public ?string $topic;
}

class Session implements StructuredOutputModel
{
    use StructuredOutputModelTrait;

    #[Constrained(itemClass: Speaker::class, minItems: 1)]
    public array $speakers;
}
```

**Element type.** Ruby writes it in the brackets of `Anthropic::ArrayOf`. PHP declares a plain `array` and points `itemClass` at a separate class that is itself a `StructuredOutputModel`.

**List size.** In Ruby, `min_items:` and `max_items:` are keywords on the `required` or `optional` declaration and never on `ArrayOf`; the line above asks for one to three speakers. In PHP, `minItems` is sent in the schema for the API to enforce, and its value must be 0 or 1. A Ruby-style lower bound such as 3 falls outside what the PHP argument allows.

**Description.** Ruby uses the `doc:` keyword after the type. PHP uses the `description` argument of `#[Constrained]`, which is included in the schema sent to the API.